**How much did one agent run cost? Claude Agent SDK.**

Read it from the `ResultMessage`, the final event of each run. Every `ResultMessage` carries per-run metrics in two attributes, `.total_cost_usd` and `.usage`. Together they cover input and output tokens, cache reads, cache writes and turn count, and you don't need to enable telemetry to see them. In Python, with `options` as your `ClaudeAgentOptions`:

```python
async with ClaudeSDKClient(options=options) as client:
    await client.query("Coffee, $6")
    messages = [m async for m in client.receive_response()]

result = messages[-1]
usage = result.usage or {}
print(result.total_cost_usd)
print(usage.get("input_tokens", 0))
print(usage.get("cache_read_input_tokens", 0))
print(usage.get("cache_creation_input_tokens", 0))
```